Two things can go wrong when a Claude Managed Agents client removes an `idle` session whose agent still has work open. The archive or delete request might be rejected with a 400, or an archive might go through and end that work. Both risks come from an open workflow run, which a status check alone does not account for. The client avoids them by waiting for every run to end, or by asking the agent to stop its runs, ahead of `sessions.archive()` or `sessions.delete()`.